A bare reference such as `#123` stopped turning into a link automatically in Claude Code as of version 2.1.84 (March 26, 2026). For an issue or PR reference to be clickable from that release on, it had to name the repository's owner and the repository itself, following the pattern `owner/repo#123`.